The progression from JavaScript and jQuery to React to Next.js offers an analogy for where agent skills may go: things get more advanced, and the layers underneath stop being a concern. On this view, today's skills are close to primitives that will be composed into fuller experiences. Guidance on correct `useEffect` use or on refactoring away waterfalls would move into the preferences of future models, while newly written skills become more complex. The prediction, along with the hope that many present skills turn obsolete, belongs to Vercel's Andrew Qu.